**Fewer mistaken blocks than at the Claude Fable 5 launch**

Developers who saw harmless requests blocked when Claude Fable 5 launched can expect this less often on its successor, although it still happens and shows up as `stop_reason: "refusal"`. Checking a codebase for security weaknesses is an allowed use, so a developer can ask the model to look for vulnerabilities in source code. The model with these lower false-positive safety classifiers is Claude Fable 5.1.